**Summaries that the writer cannot read back**

Review summaries and notices in a customer-held Amazon S3 bucket for Enterprise Frontier Safeguards (EFS) are created by a role that has no permission to fetch them afterward. That role may read and list `review-responses/*` but not write there, and only `review-cases/*` gets writing, reading and listing together. New objects alone are accepted under `review-summaries/*` and `review-notices/*`. This is the review role from the Terraform setup file, and these permissions are withheld whenever its source identity (`aws:SourceIdentity`) is `anthropic-efs-review-removal`.